**The `--subset` option for direct sample selection**

`--subset` (short form `-s`) lets `sra_geo_fetch.py download` fetch one sample group of a GEO study without the interactive menu. In the nextflow-development skill of Anthropic's bio-research plugin, it is the non-interactive alternative, used after reviewing the available groups with `sra_geo_fetch.py groups`. The value "RNA-Seq:PAIRED" restricts the download to paired-end RNA-Seq data, and `--parallel 6` in the example below runs six downloads in parallel.

```bash
python scripts/sra_geo_fetch.py groups GSE110004

python scripts/sra_geo_fetch.py download GSE110004 -o ./fastq \
    --subset "RNA-Seq:PAIRED" --parallel 6
```